`scan-meta.json` is the file that the Claude Security plugin's continue-scan recipe reads at its second step when resuming a stopped scan in Claude Code. Claude looks for it in the `runDir` (run directory) of the scan's last `Workflow` call. The recipe makes the file a precondition: if `scan-meta.json` is gone from that directory, Claude is told to say that nothing is left to continue, and to stop there.